"Accept edits" is the name that the Claude Code VS Code extension gave to its former "Edit automatically" mode in version 2.1.335 (December 3, 2026), matching Desktop and the terminal. In the extension's new look, the mode menu was reduced to modes only, with Effort and Ultracode found in the model and `/` menus. Plan mode also changed: sessions you put in plan mode reopen in plan mode after a reload, after a restart or from session history.